**Delivering the output of a slow tool on the Claude API**

Suppose a test run that Claude started as call `toolu_01` was answered with a running result, and Claude then called the `wait` tool as `toolu_02`. Once the tests finish, one `user` message can close both calls:

```json
{"role": "user", "content": [{"type": "tool_result", "tool_use_id": "toolu_02", "content": "A result arrived."}, {"type": "tool_result", "tool_use_id": "toolu_01", "content": "227 passed, 1 failed: test_login"}]}
```

The second block points back to the earlier call by reusing its `tool_use_id`. It has no `status` field because a final result doesn't require one. In async tools, which work on models that support them, such a block is called a late result.